Spotting newly added plugins in a Claude Enterprise organization is a matter of comparing two lists. Save the `id` values from one full run of the Plugins API's `GET /v1/organizations/plugins`; on the next run, any `id` missing from the saved set is new. A timestamp cutoff can miss entries, because a plugin can join the list carrying a `created_at` that predates your previous run. For that reason `created_at[gt]` does not suit the job, although it remains an accepted RFC 3339 filter alongside `created_at[gte]`, `created_at[lte]` and `created_at[lt]`.